Staying under the shared Compliance API rate limit is not enough to avoid throttling on `GET /v1/compliance/organizations/{organization_id}/security_posture`, because this Security posture endpoint has a lower limit of its own as well. Exhausting either limit produces the same status and error type, with `error.message` identifying the limit and `retry-after` giving the wait. The error is 429 `rate_limit_error`.